A bookmarking app for machine learning readers stores one unique link per model. Its developer adds six entries, Claude Fable 5, 5.1 and 5.2 and Claude Mythos 5, 5.1 and 5.2, and the duplicate check complains three times. He suspects a copy-and-paste slip.

The duplicates are correct. Anthropic documents the Claude Fable and Claude Mythos models of a given version together in one system card, its detailed write-up of those models. Six models map to three documents:

- Fable 5 and Mythos 5: https://www.anthropic.com/claude-fable-5-mythos-5-system-card
- Fable 5.1 and Mythos 5.1: https://www.anthropic.com/claude-fable-5-1-mythos-5-1-system-card
- Fable 5.2 and Mythos 5.2: https://www.anthropic.com/document/claude-fable-5-2-mythos-5-2-system-card

The fix is to let two models point at the same link. He should copy the 5.2 address exactly, as it includes `/document/` and the other two do not.